Describing a tool with JSON Schema, handling Claude's tool use response, running the tool function and sending the result back are each taught as separate lessons in Claude Academy's "Claude with Amazon Bedrock" course. Later lessons add multi-turn conversations with tools, multiple tools, batch tool use, structured data with tools, flexible tool extraction and the text editor tool. All of them belong to the "Tool use" module.